**Error sanitizing under `--json`**

`--json` makes `drop_block_probe.py`, the first-party Claude API replay probe for preserved thinking, save errors in reduced form. A 400 raised by the conversation check, which verifies that the history before a `thinking` block is unchanged on models such as Claude Fable 5.1, is rebuilt from its fixed form: block path, fixed clause and first-changed-message diagnostic. The server's own line is never stored. Every other error shrinks to its type and field path, since API validation messages can echo request values. The terminal still shows the full text.